**I picked a few rows from the review table of my shopping bot. What does `/review-commerce-agent` do with them now?**

It converts them in Step 4, titled "Convert a row". The command belongs to the commerce-builder Claude Code plugin in the GitHub repository anthropics/commerce-agents. Steps 1 to 3 map your existing shopping or merchant agent, write a decision record, and produce a conversion table that compares the agent with the reference row by row. A review alone ends there, after the command asks which rows you want converted. Step 4 then takes the rows you picked and converts those onto the reference.